`Undeposited Funds` shows up in the results of the Zoho Books tool `list_bank_accounts`, but it is a cash account and not a bank, according to the month-end-prep skill in Anthropic's Small Business plugin. When its balance is large at month end, customers have paid and the money has not yet been deposited. The skill tells Claude to name that balance as an open item in the close. It is not to be reported as cash on hand.